The product counsel plugin in Anthropic's claude-for-legal repository is one of three plugins, alongside privacy and AI governance, that form the repository's "plugin triangle". Its part is to detect when a launch has an AI component. On finding one, it hands off to two commands of the AI Governance plugin: `/ai-governance-legal:use-case-triage`, which classifies a use case against the team's registry as approved, conditional or never, and `/ai-governance-legal:aia-generation`, which runs an AI impact assessment (AIA) in the team's house style.